An expected rebuild is one of the counts in the `Prompt cache (main)` line of Claude Code's `/usage` (v2.1.251 or later). It is the same kind of event as a cache miss, a request re-processing content the cache already held, but it occurs when Claude Code has itself just rewritten the conversation by compaction or by clearing old tool results from context.

```text
1 expected rebuild (compaction or tool-result clearing)
```

This part of the line appears only after at least one expected rebuild has happened.